**We're setting up keyless Foundry sign-in for the Claude Office add-in. I assume our Entra app has to expose its own API with a scope like `access_as_user`, as it would for a gateway?**

It doesn't. A self-exposed API, with a scope such as `api://<resource-app-guid>/access_as_user`, fits the case where your own gateway validates the token. Keyless Foundry is different because the scope targets Azure's Cognitive Services resource, so the manifest uses:

```bash
entra_scope=https://cognitiveservices.azure.com/.default
```

What your Entra app, the one named in `graph_client_id`, needs is the Azure Cognitive Services `user_impersonation` delegated permission. The `entra-app` document in the `claude-for-msft-365-install` plugin covers the registration steps.